**New to Claude Managed Agents. When the agent calls a tool, whose machines run it, and do I get a choice?**

You have had a choice since May 19, 2026. A sandbox is the environment where the agent's tool execution takes place. One option is to run that execution in Anthropic's infrastructure. The other, which became available for Claude Managed Agents on that date, is a self-hosted sandbox, which you host yourself as an alternative to Anthropic's infrastructure.

If you reach Claude through Claude Platform on AWS, the date differs: self-hosted sandboxes became available there on May 29, 2026.